The LetsBot connector, which connects Claude to the WhatsApp Business management platform LetsBot, includes ten tools for sending different kinds of messages. They are `send_text_message`, `send_image`, `send_video`, `send_audio`, `send_file`, `send_location`, `send_contact_card`, `send_template`, `send_buttons` and `send_list`. Each name indicates the type of message that the tool sends.